# Briefing for quality reviewers: what an honest 8D draft contains

**Subject.** The 8D drafts produced under the root-cause-capa skill of Claude for Manufacturing, a plugin in Anthropic's claude-plugins-official repository. The 8D is an eight-discipline corrective action report. The skill's reference says that many customers, particularly automotive and aerospace ones, require it by contract, and that its fixed shape suits it to drafting.

**Two disciplines should be empty.** The skill directs Claude to leave D6 (Implement and verify) and D8 (Close and recognize) as structured placeholders, with fields laid out and nothing entered. One needs evidence that the action worked and the other needs a human signature, and both lie in the future when the draft is written. Plausible filler text is ruled out because a reviewer might skim past it and accept it. The reference warns: "An 8D with a drafted D6 is a false record of verification, and in an audit it is much worse than an incomplete one."

**D4 should show its uncertainty.** The form seems to invite a single confident answer under D4 (Root cause), and Claude is told to resist that. D4 holds the leading candidate together with its ranking and the evidence against it. If that candidate is not clearly ahead, D4 states this and names the test that would settle the matter. A customer who reads a stated confidence and a verification plan gets a true account of where the investigation stands.

**Why false confidence costs more.** The reference argues that a confident but wrong cause ends the inquiry, which makes it worse than a ranked list. Nobody looks further, the fix targets the wrong mechanism and fails, and the next occurrence becomes a recurrence after a closed CAPA (corrective and preventive action). The reference rates that as the most serious finding in the vocabulary.